Before moving from Amazon Bedrock to Claude Platform on AWS, where Anthropic operates the stack, the tech lead of a warehouse-robotics firm needs a dependency list. Its services use several languages, with Bedrock packages such as `anthropic[bedrock]` and `@anthropic-ai/bedrock-sdk`.

Claude Platform on AWS has a platform-specific SDK client, in beta. It replaces `AnthropicBedrockMantle` (for `bedrock-mantle`) and `AnthropicBedrock` or the Bedrock SDK (for `bedrock-runtime`). The packages are:

| Language | Package |
| --- | --- |
| Python | `anthropic[aws]` |
| TypeScript | `@anthropic-ai/aws-sdk` |
| C# | `Anthropic.Aws` |
| Go | `github.com/anthropics/anthropic-sdk-go/v2/aws` |
| Java | `com.anthropic:anthropic-java-aws` |
| PHP | `anthropic-ai/sdk` |
| Ruby | `anthropic` |
| Rust | `anthropic --features aws` |

PHP and Ruby keep the package names they use for Bedrock. The Python client is `AnthropicAWS`:

```python
from anthropic import AnthropicAWS

client = AnthropicAWS()
```